A startup report that lists whether a Claude model offers vision, adaptive thinking, structured outputs and context management can be built from four Models API flags in the Anthropic Python SDK. After guarding `m.capabilities` against `None` and binding it to `caps`, each feature maps to one attribute path:

```python
m = client.models.retrieve("claude-opus-4-8")
if caps := m.capabilities:
    report = {
        "vision": caps.image_input.supported,
        "adaptive thinking": caps.thinking.types.adaptive.supported,
        "structured outputs": caps.structured_outputs.supported,
        "context management": caps.context_management.supported,
    }
```